Three tool names appear on the Claude marketplace listing for the plugin that brings UKG HR and workforce data into Claude: `run_read_tool`, `run_write_tool` and `search_tool`. The plugin that provides them is UKG Bryte, which works with the user's own UKG sign-in, shows only what that user's UKG permissions allow, and is in Beta Early Access.